When a key has no organization of its own, every request it makes for a Plugin version has to say which organization to read. The organization is identified by a UUID or by an ID beginning with `org_`. On Get Plugin Version, in Anthropic's Plugins API for Claude Enterprise, the place for that value is the `organization_id` query parameter, which is otherwise optional but mandatory for such a key.